# Decision guide: which ClaudeForFoundationModels release added the model you want?

The four releases of ClaudeForFoundationModels (repository `anthropics/ClaudeForFoundationModels`) from 0.2.1 through 0.2.4 each reported one kind of feature: new Claude models. Picking among them is a matter of matching a model to the release that introduced it.

| Model you want | Release that added it | Release date |
|---|---|---|
| `claude-opus-5-5` | 0.2.1 | 2026-09-22 |
| `claude-sonnet-5-5` | 0.2.2 | 2026-09-28 |
| `claude-haiku-5-5` | 0.2.3 | 2026-10-07 |
| Opus 5.6, Sonnet 5.6 or Fable 5.2 | 0.2.4 | 2026-12-21 |

**If you need one 5-5 model.** Look up its row. The three arrived one release at a time, Opus first, Sonnet six days later, and Haiku nine days after that. Version 0.2.1 predates the additions of both `claude-sonnet-5-5` and `claude-haiku-5-5`.

**If you need all three 5-5 models.** The last of them to be added decides the matter. That was `claude-haiku-5-5`, so 0.2.3 is the earliest version to consider.

**If you need a 5.6 model.** Opus 5.6 and Sonnet 5.6 both came in 0.2.4, in a single December release that also added Fable 5.2. The 5.6 additions in that release covered Opus and Sonnet; no Haiku model was named in it.

**If you mix generations.** A project that pairs Sonnet 5.6 with `claude-haiku-5-5` draws on additions from 0.2.4 and 0.2.3. The later of those two releases, 0.2.4, is the one that sets the minimum.